Cost reductions of up to 90 percent and latency reductions of up to 80 percent are possible on the Claude API when prompt content is cached and reused. The feature behind those savings is prompt caching. No beta header has been needed for it since December 17, 2024, roughly four months after its beta debut on August 14, 2024.